**Q: I've gone through the Claude API's published prices and still have a question they don't answer. Who do I ask?**

Send additional questions about Claude API pricing to support@anthropic.com.

A few related needs have their own routes. To buy credits or manage your payment methods, use the Billing page in the Claude Console at `platform.claude.com/spending/billing`. For enterprise pricing options such as volume discounts or custom terms, email sales@anthropic.com. If you're evaluating the Claude API for enterprise use and want to ask about a trial, contact sales at `claude.com/contact-sales`. For other pricing questions, support@anthropic.com is the address to use.